**Fast mode on Claude Opus 5 and Claude Opus 4.8**

Claude Opus 5 and Claude Opus 4.8 did not follow Claude Opus 5.5 out of the fast mode research preview. When Anthropic ended the preview for Opus 5.5, it said fast mode is still a research preview on these two models. Requests to them should keep sending the beta header shown below, even though Opus 5.5 requests no longer need it.

```
fast-mode-2026-02-01
```